Lena has finished a small server that forwards support-ticket alerts into Claude Code, and she wants to try it on her own laptop. Starting `claude` the normal way isn't the route for a home-made one.

Her server is a custom Claude Code channel, an MCP server that pushes events into a session. While channels are in research preview, custom ones are not on the approved allowlist. Local testing uses the `--dangerously-load-development-channels` flag. For a server registered under the name `webhook`, the command is:

```bash
claude --dangerously-load-development-channels server:webhook
```

Claude Code shows a warning that lists the development channels being loaded, and Lena selects **I am using this for local development** to continue. If she sees "blocked by org policy," her organization's admin has to enable channels first; Team and Enterprise organizations must turn them on explicitly.